**`approximate-count` and the JQL helper endpoints**

`POST /rest/api/3/search/approximate-count` gives a fast approximate count for a query in JQL, Jira's issue query language. It is useful because Jira Cloud's `/rest/api/3/search/jql` returns no total. The `jira-api` skill in Anthropic's anthropics/claude-tag-plugins repository lists it with three helpers:

```
POST /rest/api/3/search/approximate-count          # {"jql"} -> {"count"}
POST /rest/api/3/jql/parse                         # {"queries":["..."]}
GET  /rest/api/3/jql/autocompletedata
GET  /rest/api/3/jql/autocompletedata/suggestions  # params: fieldName, fieldValue
```

`parse` validates queries and shows their parsed structure, `autocompletedata` lists JQL fields, functions and reserved words, and `suggestions` proposes field values.